A bookkeeper is using Claude Code to build a script that parses supplier invoices. One sample PDF asks for a password when opened, and another came out of an old scanner program. Claude Code can't process either attachment.

In non-interactive form, the two messages read:

```text
PDF is password protected. Try using a CLI tool to extract or convert the PDF.
The PDF file was not valid. Try converting it to text first (e.g., pdftotext).
```

He is working in an interactive session, so his versions prompt him to double press Esc and try again instead of suggesting a command-line tool.

The repair happens outside Claude Code. For protected or invalid PDFs, he removes the password or re-exports the file from its source application, then tries again with the new copy.